Elena validated her legal-drafting plugin on Monday, and a teammate merged another change to the same branch on Tuesday. She is about to send the plugin in for listing and wonders which version of the code gets examined.

When she selects **Submit for review** in the developer portal at claude.ai/directory/manage, Anthropic's directory scans the newest commit on the tracked branch or tag. That is the branch or tag entered on the **Source** step, or the repository's default branch if the field was left empty. Here the newest commit is Tuesday's.

Each scan does two things: it validates the plugin against the directory's rules again, and it runs a security scan. Monday's result doesn't cover the new code, because a validation result applies to one commit. Elena should select **Validate** again before she continues to submit.